**A per-entry lifetime override can break token exchange**

Consider a SPIRE deployment whose server-wide token lifetime is short, but where one registration entry overrides it with 90 minutes. If the Anthropic federation issuer still has its default 1-hour maximum, JWT-SVIDs (signed workload JWTs) issued under that entry are refused at Anthropic's token-exchange endpoint. The refusal comes from comparing each token's lifetime with the issuer's configured maximum, a rule that holds for any SPIFFE implementation using Workload Identity Federation. In SPIRE, two things need to stay within the limit: entry-level overrides and the server setting `default_jwt_svid_ttl`.